**Retry or re-enter: two failures when onboarding to Tres Finance**

Rejected exchange credentials and a failed API write call for different responses during Tres Finance onboarding. After a credential rejection, Claude displays the validation error and asks the user to enter the credentials again. After an error from the TRES MCP mutation, it lists the error wallet by wallet and offers to retry. Both rules come from tres-wallets-upload, a skill of the TRES Finance plugin for Claude Code.